The clusters in a literature map from Claude, meaning its groupings of papers by argument, are Claude's interpretation. They represent one reading of the debate and need to be compared with the reader's own understanding. When the reader would group papers differently, one of two things is true: the reader has it wrong, or the reader's view is sharper than Claude's. The second case is an insight worth writing up.